# The turns of a tool conversation in the Anthropic Rust SDK

Tool use on the Claude API is a conversation with several turns. Claude asks for a tool, the application answers, and the exchange repeats until Claude has what it needs. The beta Anthropic Rust SDK represents each part with a typed value.

A reply that requests tools has a `stop_reason` of `Some(StopReason::ToolUse)`. Its calls are available through the iterator `reply.tool_uses()`. For each one, `parse_input()` returns the input as the Rust type that defined the tool, and `call.result()` wraps the application's answer. Here the type is `GetWeather`, a struct with a `city: String` field:

```rust
while reply.stop_reason == Some(StopReason::ToolUse) {
    let results = reply
        .tool_uses()
        .map(|call| {
            let GetWeather { city } = call.parse_input()?;
            Ok(call.result(format!("It's sunny in {city}")))
        })
        .collect::<anthropic::Result<Vec<_>>>()?;
    params = params
        .add_message(reply)
        .add_message(MessageParam::user(results));
    reply = client.messages().create(&params).await?;
}
println!("{}", reply.text());
```

Two messages join the parameters on every pass: Claude's reply, and then one user message containing the collected results. Both `params` and `reply` are declared `mut` because each pass replaces them. When the stop reason is anything other than tool use, the loop exits and `reply.text()` holds the answer.

Every pass sends a new request, and the SDK's retry behavior covers each one. A connection error, a timeout, or a 408, 409, 429 or 5xx status is retried up to two times by default, unless the response's `x-should-retry` header says otherwise. The pause before another attempt follows the `retry-after` header, with a short exponential backoff as the alternative.